**Q: We built on Claude Opus 5.6 and some hard agent tasks are failing our evals. Should we jump straight to Claude Fable 5.2?**

Check your effort level first. Effort is the parameter that trades intelligence for speed and cost. In the capability-first approach, where you implement on Claude Opus 5.6 and optimize your prompts for it, the move to Claude Fable 5.2 comes with a condition: your evals at `xhigh` or `max` effort still fall short on demanding reasoning or long-horizon agentic work. If you have only tested lower levels, rerun the evals on Claude Opus 5.6 at `xhigh` or `max`. When the results still miss your requirements on that kind of work, move to Claude Fable 5.2 (`claude-fable-5-2`).